**When does a model swap actually kick in for a managed agent, and where do I make it?**

Make the change on the agent definition by updating its `model` field (`Model` in C# and Go). In Claude Managed Agents (beta), the new model applies to the next session you create, apart from certain cases that keep the old model. A Python update looks like this, where `agent` is the agent you retrieved:

```python
updated_agent = client.beta.agents.update(
    agent.id,
    version=agent.version,
    model={"id": "claude-opus-5-6", "effort": "medium"},
)
```

The update replaces the entire `model` value, so include every setting you want to keep, such as `speed` or `inference_geo`. If you manage the agent with `ant apply` or the Terraform provider, put the model object in the agent's file or resource instead.